**What do I tell our owner to click to stop manual Claude Tag edits?**

*I'm the engineer, not an organization owner. I want to send her exact directions.*

Send her these steps for Claude Tag read-only mode, which an organization owner turns on in claude.ai:

1. Open Claude Tag's **Slack** page and go to the **Advanced** tab: https://claude.ai/admin-settings/claude-tag/channels/slack?scopeTab=advanced
2. Turn on the setting labeled **API / Terraform read-only mode**.

Let her know that the label can mislead, because the setting limits people and leaves the API and Terraform alone. After it's on, claude.ai and Slack refuse most manual changes to Claude Tag, her own included, while scripts or Terraform calling the Claude Tag API (beta, Claude Enterprise organizations only) keep working as before.